A high school teacher prepares a set of quick votes for each Zoom class, and the school's technology aide wants to load them all by script, then correct or drop one later. The Polls tag of the Zoom Meetings API handles this, as inventoried by the partner-built Zoom plugin for Claude in `anthropics/knowledge-work-plugins`:

```
POST   /meetings/{meetingId}/batch_polls     createBatchPolls
POST   /meetings/{meetingId}/polls           meetingPollCreate
GET    /meetings/{meetingId}/polls           meetingPolls
GET    /meetings/{meetingId}/polls/{pollId}  meetingPollGet
PUT    /meetings/{meetingId}/polls/{pollId}  meetingPollUpdate
DELETE /meetings/{meetingId}/polls/{pollId}  meetingPollDelete
```

The whole set goes in through `batch_polls`, while a single addition uses `POST` on `/polls`, the same path that `GET` uses to list polls. Fetching, correcting or deleting one poll requires its `pollId`, and the correction uses `PUT`. The base URL is `https://api.zoom.us/v2`.